**Comparing discounted spend with list price in a Claude API cost report**

To see how far discounted spend falls below list price, compare two string values that are both expressed in fractional cents, so `"700"` means $7.00 and not $700. The pre-discount list price is `list_amount`. The post-discount figure, which does not yet reflect credits, is `amount`. The currency code beside them, `currency`, reads `"USD"` in all cases for now. These fields make up part of the `cost` object in each row of Get Cost By Dimension (`GET /v1/organizations/analytics/cost`), a beta endpoint.